At a manufacturing plant, the workstations on the shop floor sit on a network segment that can't reach a git server or an HTTPS file host. The site administrator wants the engineers there to have the company's maintenance plugin in Claude Desktop on 3P (third-party), and he has read that a plugin marketplace is the recommended way to distribute plugins.

A plugin marketplace is a catalog file, `marketplace.json`, that lists Claude plugins, and it is hosted in one of two places: a git repository or an HTTPS host. Because these workstations can reach neither, a marketplace doesn't fit them. The right choice for such devices is to deploy plugins from a directory instead. For office machines that can reach a git server or an HTTPS file host, the marketplace remains the recommended method.